Lesson plans from a teachers' planning tool cover the warm-up and the main activity, then break off partway through the homework section. The developer set a small output limit to keep replies short and now needs to know when it bites.

The Claude Messages API returns `stop_reason: "max_tokens"` when the output reached the `max_tokens` limit in the request. Two remedies apply: raise `max_tokens`, or continue the response in another request. This Python code takes the first route:

```python
messages = [{"role": "user", "content": "Write a lesson plan on fractions"}]
response = client.messages.create(
    model="claude-opus-5-6", max_tokens=1024, messages=messages
)
if response.stop_reason == "max_tokens":
    response = client.messages.create(
        model="claude-opus-5-6", max_tokens=4096, messages=messages
    )
```

If the truncated response contains an incomplete tool use block, a retry with a higher limit is required. Requests that enable Resumable Messages (beta) follow that feature's own steps for `max_tokens` instead.